**Keeping a placeholder inside a skill description in Claude Code**

To leave a placeholder in the middle of a skill's descriptive text and have it read correctly, change the bracket style. In the `description` and `when_to_use` fields of `SKILL.md` frontmatter, Claude Code turns `<branch>` into `&lt;branch&gt;` on display. This version has the problem:

```yaml
description: Run the tests on <branch>
```

This version shows just as it was written:

```yaml
description: Run the tests on [branch]
```

The characters that make the difference are square brackets, `[` and `]`, used in place of the angle brackets.